Handing the tunnel token and server certificate to the proxy and cloudflared containers as secrets is the last task when you provision an MCP tunnel on Claude Platform (research preview) by hand. Before that, you create the CA and certificate yourself with a tool like `openssl`, register the CA in the Claude Console, and copy the token from there too. No setup component (the automating `setup` binary) takes part. This is the manual flow, labeled "Without programmatic access". The Helm chart names it External mode, and `setup.enabled: false` turns it on.